**Developer > Configure Third-Party Inference…** opens the in-app configuration window of Claude Desktop on 3P. To configure Microsoft Foundry there, an administrator works on an evaluation device:

1. In the **Connection** section, set **Inference provider** to **Foundry**.
2. Fill in the connection fields in the **Foundry credentials** card.
3. Under **Models**, add at least one **Model list** entry using the Microsoft Foundry deployment name.
4. Click **Export** to produce a `.mobileconfig` file (macOS) or a `.reg` file (Windows).
5. Deploy the file with MDM.